**Not waiting for a slow test run in VS Code**

Whenever Claude starts the full test suite, Daniel sits and watches it for ten minutes. He builds mobile apps and uses Claude Code inside VS Code, and he would rather spend that time on the next task.

Claude Code 2.1.287 (October 1, 2026) added "Run in background" to VS Code for this. The option appears on a running command or a running sub-agent. Choosing it moves that work to the background, and Daniel can keep working.

He also wants to see how the tests are going. The same release began showing the output of background shells and Monitors on their cards in the VS Code agent map. So Daniel picks "Run in background" on the test command, carries on with his task, and reads the output on its card in the agent map.